**Q: Our IT office hasn't confirmed the data terms yet. I assume the legal-clinic plugin wants students kept off real client files until that's settled?**

That's correct. The account tier and data-handling terms are one of four ethical and confidentiality preconditions in the `cold-start-interview` skill, the setup step of Anthropic's `legal-clinic` plugin in the anthropics/claude-for-legal repository. The other three are client consent and disclosure of AI use, handling of privileged and confidential material, and practice-area heightened confidentiality. If any one of them is unresolved, the skill tells Claude to do two things: flag the open item in the plugin config, and note that students should not use the plugin on real client matters until it is resolved.